**Need the exact output names for the EFS role ARNs. List?**

The CloudFormation stack that sets up a customer-held Amazon S3 bucket for Claude Platform's Enterprise Frontier Safeguards (EFS) creates seven IAM roles and outputs one ARN for each:

- `IngestRoleArn`: the role for writing
- `ReadRoleArn`: the role for reading
- `MaintenanceRoleArn`: the role for maintenance
- `MediaErasureRoleArn`: the role for erasing media
- `VerifyRoleArn`: the role for "Test setup" and later checks
- `TranscriptsRoleArn`: the role for transcripts
- `ReviewRoleArn`: the role that writes review cases and reads the customer's responses

Every name ends in `RoleArn`. These names appear in the published template, which is a review-only copy. The stack itself is deployed from the file in the **Connect storage** dialog box.